**Q: We just switched our computer use members to deferred loading. The entry has carried our cache breakpoint for months. Leave it there?**

Move it. Once the members of a client toolset (`computer_toolset_20260801` or `browser_toolset_20260801`) use `defer_loading`, the entry shouldn't carry `cache_control`. Deferred definitions are loaded on demand through tool search, and they are not part of the cached prefix, which is the portion of the prompt that a breakpoint marks for caching.

Remove this field from the toolset entry and set it on a tool in the same Claude Messages API request that isn't deferred:

```json
"cache_control": { "type": "ephemeral" }
```

For a toolset whose members don't defer, the entry remains the correct place for `cache_control`. It never goes inside a member's value in `configs`.